Two minimal rules, each naming just a host, went into an agricultural co-op's setup: one to let Claude read a crop price feed and one to shut out a discontinued portal. The developer wonders whether they cover the same range of requests. They don't, because the Claude Tag API (a beta for Claude Enterprise organizations only) fills omitted `match` fields according to the kind of domain entry being added.

```json
{"match": {"hosts": ["prices.example.com"]}, "action": {"type": "allow"}}
```

This allow entry gets port `443`, the methods `GET`, `HEAD` and `OPTIONS`, and every path. It won't match a `POST` unless `methods` says so.

```json
{"match": {"hosts": ["portal.example.com"]}, "action": {"type": "block"}}
```

The block entry is broad by default: every port, every method and every path. `hosts` has no default for either kind and is always required.